Every Monday, Diego, a support team lead, opens a tool that his team has connected in its channel, copies out what he needs, and pastes it into a separate chat with Claude to get help. The copying is tedious, and he wishes the assistant could work with that tool directly.

Claude Tag fits this need. It is Claude working inside a team's channels and threads. In a channel, Claude Tag has its own account, and it can use the tools that the team has connected in that channel. Diego can tag it in the support channel and describe the Monday job as he would to a teammate, leaving Claude to use the tools connected there. For this to work, Claude Tag has to be installed in the workspace, and Diego needs access to it in that channel.